Humans flowing through Grand Central Station and money passing through financial systems are two images for the dynamic nature of biological systems. Most observations, by contrast, capture a single timepoint and a single perturbation, so biologists know the "parts lists" but seldom the processes. That argument comes from the scientific-problem-selection skill in Anthropic's Bio-Research plugin, which turns it into a prompt for finding research ideas: Intuition Pump #4, titled "Static vs. Dynamic Understanding".